**Claude Tag in the Anthropic Go SDK**

Claude Tag endpoints for Claude Enterprise organizations were added in version 2.3.0 of the Anthropic Go SDK, released on 2026-10-23. Version 2.9.0 (2026-11-10) added `reply_mode` to Claude Tag Slack channel settings, and it added Claude Tag metrics to the analytics summaries and users reports. Version 2.10.0 (2026-11-16) added Update Bundle, which sets a Claude Tag Bundle's instructions, and it returned `instructions` on Bundle.